**"Open in CLI" in Claude Code cloud sessions**

"Open in CLI" is the option to use when a Claude Code cloud session is already working on a task and the user realizes that Claude needs guidance. CLI stands for command-line interface. A cloud session is a Claude Code session that runs on cloud infrastructure with code from a GitHub repository, normally without active supervision. Tasks are best scoped so that no mid-task input is required, and "Open in CLI" covers the case where that need shows up anyway.